"Failure Domains" is the list in the Zoom plugin's Android Lifecycle Workflow that sorts what can go wrong in an Android app built on the Zoom Meeting SDK. It has four entries:

- Initialization errors
- Auth/signature mismatches
- Join/start parameter mismatches
- Device/media state mismatches

The Zoom plugin, which is partner-built and kept in Anthropic's knowledge-work-plugins repository, is a Claude plugin for planning, building and debugging Zoom integrations.